**Q: Our Slack workspace has Claude switched off and carries the instruction "Keep answers brief." I want Claude active in just one support channel with an extra instruction. Do I have to enable the whole workspace, and will the brevity rule vanish?**

No on both counts. Claude Tag (Claude as a Slack teammate) gives each setting its own inheritance rule. For on/off, a channel may turn Claude on even though its workspace keeps Claude off, so the workspace can stay as it is. Instructions are additive: what you store on the channel is added to the workspace's instructions, so "Keep answers brief." still applies alongside your new text. You can store channel settings with the Claude Tag API, a beta limited to Claude Enterprise organizations.